**Q: Claude Code hooks can only run shell commands, right? I'd need to script any "is the task done?" check myself.**

Not necessarily. Hooks with `"type": "command"` run a shell command, but a Claude Code hook can also be configured with `"type": "prompt"` and a `"prompt"` field containing written instructions. The claude.com article "Claude Code power user customization: How to configure hooks" (December 11, 2025) uses this form for its example Stop hook, which fires when Claude finishes responding:

```json
{
  "hooks": {
    "Stop": [
      {
        "hooks": [
          {
            "type": "prompt",
            "prompt": "Review whether the task is complete. If all requirements are met, respond with 'complete'. If work remains, respond with 'continue' and specify what still needs to be done."
          }
        ]
      }
    ]
  }
}
```

The prompt asks for one of two answers: 'complete', or 'continue' along with the remaining work.